When a colleague has already answered an email thread, the business owner's digest gives it a single line and no draft reply is written; such threads appear under "Covered by someone else". Replies that Claude did draft are shown by sender with a one-line summary, and similar ones are grouped, as in "3 scheduling replies" in the made-up worked example; these appear under "Drafted and waiting". Both rules come from the digest format of inbox-manager, a skill in Anthropic's Small Business plugin.